**Manual mode and design system saves**

**Manual** mode in Claude Desktop on third-party (3P) makes Claude ask before a task first saves to a design system, the brand files that a user added on the computer. From version 20.24353.0, Claude also asks at each later save until the user chooses **Allow for this task**. A chat behaves differently: Claude saves there without asking. One exception covers design systems added before Claude Desktop 20.10192.0, for which Claude asks before every save, chats included. Having Claude change a design system requires 20.10192.0 or later.